**Matching a parameter on an MCP tool**

To match a parameter on an MCP tool, a Claude Code permission rule uses parentheses, and that syntax has limits. It doesn't work in an allow rule, nor in a rule that covers more than one tool. Only deny and ask rules aimed at one tool support it. A rule that breaks these limits draws the message `Parentheses in an MCP rule work only in deny and ask rules on one tool`.